Adversarial SQL review is a step marked "MANDATORY" in Anthropic's warehouse skill skeleton, the placeholder outline of its main warehouse skill published June 3, 2026. Claude is told to spawn a reviewer sub-agent, shown as `[sql-reviewer]`, for every query before giving the final answer. Any blocking findings must be fixed and then re-reviewed. The instruction closes with "do not self-certify".